**I never asked for web tools, so my Claude Managed Agents agent can't search or fetch pages, right?**

Not if you added the toolset bare. `{ "type": "agent_toolset_20260401" }` enables all eight built-in tools, and `web_search` and `web_fetch` are among them. Turning those two off takes explicit entries: keep `default_config.enabled` at `true` and disable each web tool in `configs`.

```json
{
  "tools": [
    {
      "type": "agent_toolset_20260401",
      "default_config": { "enabled": true, "permission_policy": { "type": "auto" } },
      "configs": [
        { "name": "web_fetch", "enabled": false },
        { "name": "web_search", "enabled": false }
      ]
    }
  ]
}
```

The other six (`bash`, `read`, `write`, `edit`, `glob`, `grep`) remain available. List both web tools, since each entry affects only the tool it names. The `auto` policy shown is the recommended one for this toolset and is a separate setting.